Marta, a data engineer at a logistics firm, is connecting Claude Code to her team's Amazon Bedrock account. She enters her AWS details in the guided setup, watches it sit for a minute, and then sees:

```text
Timed out after 60s waiting for AWS. Check your network and proxy settings; if a credential helper needs longer to prompt you, raise CLAUDE_CODE_AWS_CHAIN_RESOLVE_TIMEOUT_MS.
```

This comes from Claude Code's Bedrock setup wizard. While verifying credentials, the wizard calls AWS for tasks such as the credential lookup and the identity check. One of those calls didn't finish within the limit, so the wizard stopped waiting and failed the verification step.

The number in the message is Marta's current limit. It is 60 seconds by default. A colleague who has set `CLAUDE_CODE_AWS_CHAIN_RESOLVE_TIMEOUT_MS` would see his own value there instead. Marta should look at her network, proxy and credential helper before retrying.